**Getting the ARN of a Bedrock memory store in Terraform**

An Amazon Bedrock memory store, the named container for agent memories, may have its own ARN, and that ARN stays the same for good. Some stores were created without one, in which case the lookup gives null. The Anthropic Terraform provider (public beta) exposes this value as `resource_arn` on its `anthropic_beta_bedrock_memory_store` data source. It should not be mistaken for an IAM role's ARN, because it refers to the store.